The grader has marked a museum's audio tour script as `satisfied`, and the content tool now has to hand the file to a curator. The script came from an outcome in Claude Managed Agents (beta), a session mode in which the agent revises a deliverable while a separate grader scores it against a rubric.

The agent wrote the script to `/mnt/session/outputs/`, a directory that self-hosted sandboxes don't have. The tool waits until the session is idle and then fetches the file through the Files API with `scope_id=session.id`, as written in the Python SDK. Outcomes add no special download route; any session's outputs are fetched this way.

The header deserves attention. The SDK sets `managed-agents-2026-04-01` automatically on `client.beta.sessions.*` calls, but `files.list` is a Files API call, and it needs the `managed-agents-2026-04-01` beta header in order to use `scope_id`.